Mei writes an MCP server for a wedding-planning app. One tool confirms the seating chart, and it only makes sense if the couple actually responds. Some apps pre-approve all of her server's tools, so the couple never sees it.

For apps built on the Claude Agent SDK, her server can mark the tool by setting `_meta["anthropic/requiresUserInteraction"]`. Calls to a marked MCP tool go to the app's `canUseTool` approval callback even when an allow rule matches. `AskUserQuestion` is treated the same way. Both leave the permission flow at the ask-rules step, before allow rules are checked.

Two conditions apply. The MCP annotation requires Claude Code v2.1.199 or later. In `dontAsk` mode, both `AskUserQuestion` and the annotated tools are denied instead, because that mode turns each prompt into a denial.